**Q: I ticked "User prompts" in our Cowork monitoring settings and a second box got ticked by itself. Is that a bug? Will unticking undo both?**

It's intended, and unticking won't undo both after you've saved. In the **Content capture** settings for Cowork's OpenTelemetry export (Team and Enterprise plans), **User prompts** adds the text that users type to the events your collector receives. Selecting it also selects **Claude's responses**, which adds model response text.

After the selection is saved, clearing **User prompts** leaves **Claude's responses** selected, so look at that second checkbox too if you want response text gone. On devices, the matching category in the `otlpContentCapture` managed configuration key is `userPrompts`.